The founder of a language tutoring app resends the same long lesson plan to Claude with every student message, and he is building a spreadsheet to estimate what reusing that text would save. He needs to know what storing it costs and what reading it back costs.

Prompt caching on the Claude API prices these two events differently. A cache write, which stores new content, costs 25 percent more than base input tokens when the entry uses the 5-minute TTL (time to live). A cache read, which reuses stored content, costs much less than uncached input. It is generally 10 percent of the base input token price, but the read price differs by model, so no single figure holds for all of them. His spreadsheet should use base price times 1.25 for 5-minute writes and look up the read price for the specific model the app calls.